**Q: Claude Code agent proxy profiles: what's the difference between unbinding one and deleting it, and which events track them?**

A profile is a named, reusable bundle of access policy that administrators bind to parts of the organization. Binding applies its policy to Claude Code sessions in a scope. Unbinding removes the policy from sessions in that one scope. Deleting goes further and removes the policy from everything the profile was bound to.

The Compliance API feed, `GET /v1/compliance/activities`, records five types:

- `ccr_agent_proxy_profile_created`
- `ccr_agent_proxy_profile_updated` (its configuration changed)
- `ccr_agent_proxy_profile_deleted`
- `ccr_agent_proxy_profile_bound`
- `ccr_agent_proxy_profile_unbound`